An urgent hotfix, a bug fix of a single line, a trivial change, or a task that is simple and already well defined does not call for the `/feature-dev` command in Claude Code. These four items form the "Don't use for" list in the README of the Feature Development Plugin (feature-dev), which Anthropic maintains in its claude-plugins-official repository.